A travel-booking company is adding a new hire as a read-only reviewer of its security settings in claude.ai. The administrator assumes the newcomer will see the statuses but not the notes that senior staff wrote last year.

That assumption is wrong for the Security posture page, where a member's role does not change which comments are displayed. A member with **Can view** or **Can manage**, the two settings in a custom role's **Security posture** row, sees every comment that the page shows an Owner. This includes:

* comments that other members saved
* comments saved before the member got access to the page
* "reasons", the page's name for comments on an accepted risk for an automatic control or an information-only control

Granting **Can view** gives the new hire all of these, so the administrator can read through the existing comments first and then decide.